**What does the Apify plugin in the Claude marketplace actually let me do?**

The Apify plugin gives you two paths. You can run ready-made Actors from Apify, or you can build and publish Actors of your own. An Actor, in the plugin listing's terms, is a serverless cloud program for web scraping, automation and data processing. Someone who only wants data can rely on Actors that already exist, while a developer can create a new one and put it out. The listing calls Apify "the largest marketplace of tools for AI", which is the listing's own description of the service.